**Default action for sampling arguments: delete them**

A Claude API call written for 0.x of the `anthropic` Python SDK may pass `top_p`, `top_k` or `temperature` out of habit. On 1.x the normal fix is removal. One case is treated differently: a call pinned to an older model, whose code visibly relies on the value, in a project that continues to send API version `2023-06-01` after upgrading. With the owner's agreement, that call alone can carry the setting in `extra_body`.

```python
top_k=40                   # remove on 1.x
extra_body={"top_k": 40}   # the narrow exception
```